Searching the Activity Feed for Claude Tag block entries calls for the value `deny`, since that is how a rule event labels them. An allow entry is labeled `allow`, and an entry that requires approval is labeled `require_approval`. These values sit in the `action` field of `ccr_agent_proxy_rule_created` and `ccr_agent_proxy_rule_updated`, the events recorded when a Bundle's domain entry is added or changed while the Compliance API is on. The Claude Tag API is a beta feature that only Claude Enterprise organizations can use.